The Legal plugin for Claude helps in-house legal teams speed up contract review, NDA triage, and compliance workflows. It supplies ready-made skills, each of which teaches Claude to do one task; `/triage-nda` and `/review-contract` are two of them. After the plugin is added, a skill runs in any chat by typing `/` and its name. The plugin can also be customized so its skills follow the team's own process.